**Firewall logs on our self-hosted worker show no search traffic, yet the Claude Managed Agents agent clearly searched the web. Where did those requests come from?**

They came from Anthropic's servers. In Claude Managed Agents, the two web tools in the prebuilt toolset `agent_toolset_20260401`, `web_search` and `web_fetch`, always run on Anthropic's side. That holds for both environment types, `cloud` and `self_hosted`.

What your worker supplies and runs in a `self_hosted` environment is the file and bash tools. It never executes the web tools. To control the agent's web access, disable `web_search` or `web_fetch` in the toolset's `configs`, or restrict them with `allowed_domains` or `blocked_domains`. Of the environment's `networking` choices, only `limited` restricts these two tools.